**Screened but not deeply reviewed: a Claude connector label**

Some connectors in Claude's directory come from outside developers and have passed Anthropic's screening before listing without receiving an in-depth review. Claude labels these Community. With such a connector, the decision to connect rests on trust in the developer, because Anthropic neither controls the tools on offer nor promises that they will behave as intended or stay the same over time. A user who doesn't trust the developer should leave the connector unconnected.